**Letting Claude Code subagents continue on a fallback model after a flag**

Subagents in Claude Code don't pause for your decision when a safety classifier flags a request, so under **Ask each time** they can fail instead of continuing. To allow them to re-run the request on a fallback model, where one is available, run `/config`, open **Switch models when a message is flagged**, and select **Switch automatically**. The trade-off is that one choice covers both places, so flagged requests in the main conversation change models without a prompt as well.